**I add up `usage.input_tokens` and `usage.output_tokens` from every response to get per-conversation totals. That should still be right once I start compacting on demand, shouldn't it?**

No, that method undercounts. In the Claude API's on-demand compaction beta (header `compact-2026-09-04`), a request with the `compaction` parameter gets back a summary block and no reply. Since no reply was generated, the top-level `input_tokens` and `output_tokens` on that response are both zero.

The summarization work is still billed. It appears inside `usage.iterations`, as the entry for `compaction`. To get the real consumption of a conversation, sum across `usage.iterations` and stop relying on the top-level fields. If you keep the current approach, every compaction request will look free in your totals even though you paid for it.